`approve` and `deny` are the two action endpoints on spend limit increase requests in the Spend Limits API for Claude Enterprise. Each takes the ID of the request in the path and settles one member's request for a higher limit:

```text
POST /v1/organizations/spend_limit_increase_requests/{id}/approve
POST /v1/organizations/spend_limit_increase_requests/{id}/deny
```

Both use the `POST` method, which in this API calls for an Enterprise Admin API key with the `write:spend_limits` scope. That requirement applies to a denial just as it does to an approval.